In Ingrid's monorepo, a Claude Code hook is meant to fire for files under any folder named `tests`. Since an update it has fired only for the top-level `tests` folder and ignored the ones inside each package, while her deny rule with the same pattern still catches them all.

The cause is the hook's `if:` condition, the pattern that decides when it applies. Claude Code 2.1.214 (July 18, 2026) changed single-segment `dir/**` conditions to match only `<cwd>/dir`, the folder directly under the current working directory. Any-depth matching requires `**/dir/**`. Ingrid replaces `tests/**` in the condition with:

```
**/tests/**
```

Her permission rules need no edit, because `deny` and `ask` permission rules kept their any-depth match in that release.